Agentic Analysis is a feature of SonarSource's SonarQube plugin for Claude. When it is enabled, the plugin's PostToolUse hooks run SonarQube analysis after every file edit, and the user does not invoke anything manually. SonarSource says this catches issues the moment they are introduced, rather than after a CI (continuous integration) pipeline or a pull request. The feature requires SonarQube Cloud, with those features enabled in the organization's admin settings.